Samuel, a graduate student, finished a group project and no longer wants Claude reaching the app his team used. He has put off cutting the link because he fears losing his account there, along with months of notes.

Disconnecting a service in Claude doesn't delete the account he holds with that service. Connectors are the links that give Claude access to outside apps, and all his connected services are listed in the Connectors section. Selecting one lets him review its permissions or disconnect it. The "Disconnect" option is on the connector's page or in its three-dot menu. If he isn't sure yet, he can open the service first, look over what it's permitted to do, and decide from there.